**`context_management` in `client.beta.messages.toolRunner()` (TypeScript)**

`context_management` is the parameter that carries server-side compaction settings to the Claude TypeScript SDK's tool runner. Its `edits` array takes a `compact_20260112` entry whose `trigger` sets the input token count at which the API summarizes the conversation. The beta `compact-2026-01-12` goes in `betas`. On API version `2026-10-21`, this setup stands in for `compactionControl: { enabled: true, contextTokenThreshold: 100_000 }`.

```typescript
const runner = client.beta.messages.toolRunner({
  // ...
  betas: ["compact-2026-01-12"],
  context_management: {
    edits: [{ type: "compact_20260112", trigger: { type: "input_tokens", value: 100_000 } }]
  }
});
```

A trigger `value` cannot be lower than 50,000 tokens.